**Q: Zoom Video SDK, Linux, C++. How do I turn my own audio, camera and screen share on and off?**

Use helpers, the objects that control your own streams. You get each one from the SDK object, as the Zoom plugin's Video SDK for Linux guide shows:

```cpp
IZoomVideoSDKAudioHelper* audio = video_sdk_obj->getAudioHelper();
audio->startAudio();
audio->muteAudio(true);

IZoomVideoSDKVideoHelper* video = video_sdk_obj->getVideoHelper();
video->startVideo();
video->stopVideo();

IZoomVideoSDKShareHelper* share = video_sdk_obj->getShareHelper();
share->startShare();
share->stopShare();
```

`getAudioHelper()` gives you `startAudio()` and `muteAudio(true)`. `getVideoHelper()` gives you `startVideo()` and `stopVideo()`, and `getShareHelper()` gives you `startShare()` and `stopShare()`. Here `video_sdk_obj` is the `IZoomVideoSDK*` returned by `CreateZoomVideoSDKObj()`. These calls act on your own streams; other users' streams are received through pipes instead.